For a single repetition of an example, a hillclimb eval report (claude-api skill, state schema v2) can store why the judge scored it as it did, which model answered, runtime numbers and a screenshot of the output. Judge rationales are strings keyed by metric id in `explanation`. The model id comes from the response and goes in `model`. Runtime numbers are keyed by perf field id in `perf`, and the screenshot's relative path goes in `attachment`. All four are optional fields of `RepResult`:

```json
{ "scores": { "clarity": 8 }, "explanation": { "clarity": "Well organized." },
  "perf": { "latency_s": 3.2 }, "attachment": "shots/rep0.png" }
```